**Converse or InvokeModel: which Claude features depend on the choice?**

*A developer starting a research assistant writes:* On Amazon Bedrock (`bedrock-runtime`) I'd like Claude to read PDF papers, get new instructions as a session goes on, and shrink long histories. I assumed the two Bedrock APIs are interchangeable.

For PDFs they are: PDF input works through the Converse API and through the InvokeModel API. The other two needs point to InvokeModel. Mid-conversation system messages are offered through InvokeModel on select models, and Claude Sonnet 5 is not one of them. Compaction on demand, which has Claude summarize the conversation into a `compaction` block, is in beta and must be called with InvokeModel, not Converse, on a supported model. Since your plan includes both, build on InvokeModel and check that your model supports each feature.